Consistently superior performance on coding tasks, with high accuracy and security standards maintained, was among the reasons one cybersecurity engineering team picked Claude on Google Cloud over the other AI solutions it evaluated. The judgment reflects that team's own comparison, as told in Anthropic's customer case study. The team was led by Gunjan Patel at Palo Alto Networks, which deployed Claude 3.5 Sonnet and Claude 3.5 Haiku.